**Since the legal-clinic plugin's court version is called "court-ready," I can file it straight away, can't I?**

No. The court-ready draft from the `status` skill in Anthropic's legal-clinic plugin (anthropics/claude-for-legal) opens with a banner stating "Court filings ALWAYS require professor review before filing." The draft is formatted per local rules, with a caption, a signature block for the student attorney under the professor's supervision, and a certificate of service if it is filed. It also closes with a note listing what to check against the court's current rules:

```markdown
[VERIFY: caption format, local status report requirements, service
requirements — per current [Court] rules]
```